**A worked example for dashboards, portfolio analytics and automated reports**

A developer who wants Claude to turn financial statements, portfolio holdings and quarterly metrics into spreadsheets, slide decks and PDF documents has a worked example to follow. It covers three goals, namely financial dashboards, portfolio analytics and reporting workflows that run automatically, and it reaches them by attaching Claude's Excel, PowerPoint and PDF skills to API requests made in Python. That example is the Claude Cookbook notebook "Claude Skills for financial applications", which was published on October 15, 2025.